**How to order a few-shot Text to SQL prompt for Claude**

To give Claude a role, a database description, worked examples and a question in one prompt, the parts can be separated with XML tags in this sequence:

1. The role line: "You are an AI assistant that converts natural language queries into SQL."
2. Tables and columns inside `<schema>` tags.
3. Example questions with their SQL inside `<examples>` tags.
4. The user's question inside `<query>` tags.
5. The closing line: "Provide only the SQL query in your response, enclosed within <sql> tags."

The Python function that produces this layout in the Claude Cookbook's Text to SQL guide of September 23, 2024 is called like this:

```python
prompt = generate_prompt_with_examples(schema, user_query)
```